**Q: Checking something: the payroll-prep skill in Anthropic's Small Business plugin won't add holiday premium pay unless I've told it we have a policy. Right? And does vacation time count toward overtime?**

Right on the first point. Under the skill's overtime rules, holiday premium pay applies only if the owner has a stated policy, and it is never assumed. On the second point, the rules say that PTO (paid time off) usually does not count toward overtime hours. Because this is a usual practice rather than a certainty, the skill must state the assumption when PTO falls in a week with overtime, which lets the owner correct it if the business counts those hours differently.